An orchestration mode, the session-level switch that makes a Claude API agent fan substantive work out to parallel subagents by default, is expensive in tokens. The fan-out multiplies usage because one request can spawn many subagent conversations. For that reason, the mode is best reserved for work whose value justifies the added cost.